Real multiagent workloads on the Claude API typically call for an isolated interpreter to run model-written orchestration programs, a journal store that outlasts restarts, and a session-wide limit on subagent launches. These needs correspond to sandboxed orchestration scripts, durable journaling, and budget enforcement. They are the usual additions when building a production harness from Claude's orchestration mode example, a demonstration of standing consent for subagent fan-out that was kept small on purpose.